Marisol builds a Windows desktop app for remote language tutoring, and her students keep reporting frozen video without knowing whether their connection is at fault. She wants the app to notice trouble and say so. The Zoom plugin in Anthropic's knowledge-work-plugins GitHub repository, under `partner-built/zoom-plugin`, includes a Meeting SDK for Windows example on service quality monitoring that fits her case. It shows how to monitor video, audio and screen sharing quality during meetings in order to detect network issues and notify users of unstable conditions. The file is `skills/meeting-sdk/windows/examples/service-quality.md` inside the plugin. The approach works with both Default UI and Custom UI, so Marisol can use it whichever of the two her app runs. It covers per-stream quality methods, a real-time callback and detailed statistics.